**I post a mix of Shorts and longer videos, and a friend mentioned the YouTube Analytics - Automations.app plugin. My impression is that it only reports on past performance and can't help me plan experiments. Is that right?**

No, its listing in the Claude marketplace describes more than reporting. The plugin is said to design title and thumbnail tests, so planning experiments is part of its stated scope. Two other listed tasks fit your situation. It compares YouTube Shorts with long-form videos, and the listing says that it does so "carefully." It also measures website traffic "without overstating attribution," meaning without giving more credit for those visits than is warranted. These are the listing's own claims about the YouTube Analytics - Automations.app plugin.